# Questions and answers: responses from Claude Tag's Bundle credential API

These answers cover the beta endpoint `POST /v1/organizations/claude_tag/bundles/{bundle_id}/credentials`, which adds a credential to a Claude Tag Bundle. A credential is a secret for an outside service that Claude Tag attaches to the requests of sessions using the Bundle.

**What does success look like?**
The status is 200, and the body is an object whose `type` is `bundle_credential`. Its other fields are `id` (starting with `apc_`, for example `apc_01SvpyRQK3nN6eH9uhRA7n1q`), `bundle_id`, `display_name`, `allowed_hosts`, `path_prefixes`, `auth`, `read_only`, `created_at`, `updated_at` and `last_used_at`.

**Why is `last_used_at` null?**
The credential has never been sent. Once it has a value, that value can trail the actual last use.

**Can the token be read back?**
No. For a bearer credential, which sends fixed headers, each entry of `auth.headers` in the response holds a `name` and nothing else.

**When does a later change need the secret again?**
An update needs it when it widens what the credential matches, so that a request not matched before now is, or when it alters a setting in `auth`. Leaving the secret out of such an update produces `credential_auth_required` with status 400.

**Which codes come with a 403?**
There are five: `remote_sessions_not_enabled`, `organization_level_scoped_api_key_required`, `compliance_configuration_restricted`, `claude_tag_writes_not_enabled` and `api_key_scope_missing`.

**What status do the `cmek_` codes carry?**
Both `cmek_operation_unsupported` and `cmek_not_ruled_out` are returned with HTTP 400, not 403.